# One chat service, three clouds: what SDK tracing covers on each

A retailer runs a Python support assistant built on the Messages API. One deployment calls the Claude API directly, a second goes through Microsoft Foundry, and a third uses Amazon Bedrock. The operations group wants the same request-level visibility in all three.

OpenTelemetry tracing in the Anthropic SDK can provide it. The SDK emits a span, a record of one operation in a trace, for each request that it sends, and the application's own exporter delivers those spans to an observability platform. For the Messages API, this is available on seven platforms:

1. Claude API
2. Claude Platform on AWS
3. Claude Models on Google Cloud (Anthropic managed)
4. Amazon Bedrock
5. Amazon Bedrock (bedrock-runtime)
6. Claude Models on Google Cloud (Google managed)
7. Microsoft Foundry

All three of the retailer's deployments are on that list. The assistant may also use a different Claude model in each deployment without losing spans, since SDK tracing works with every model. The variable to watch is the pairing of platform and API.

That pairing starts to matter if the assistant later adopts Managed Agents. Microsoft Foundry offers SDK tracing for the Messages API with all models, but Managed Agents is absent from the APIs listed for it. Amazon Bedrock has the same limit, and switching to the bedrock-runtime variant changes nothing: each of the two lists the Messages API only. If the retailer wants to stay with an AWS offering and trace Managed Agents requests from the SDK, Claude Platform on AWS is the one that lists both APIs.